A document controller is sorting new Fusion files and wants to tell, from the name alone, which came from a design study and which from a quote.

Claude for Manufacturing's `adapt-prior-model.md`, which copies an existing model into a new document before changing parameters, names the copy by caller. The `design-space-explore` skill uses the variant's ID, traceable to its parameter set as described in `variant-generation.md`. Path B of `rfq-to-quote`, which adapts a prior part's model for a quote line, uses this pattern:

```
<inquiry>_L<line>_<part>_R<rev>
```

That is the same name a model built from a drawing would get.

She may find that a study produced no separate file. Where the engineer asked for one, `design-space-explore` may use a clearly named configuration of the base model instead. Path B has no such option and always uses a new document.